Among the tools of the Duvo plugin for Claude is a group that deals with cases, the items held in Duvo case queues. It includes `createCases` and `assignCaseLabels`, along with three bulk operations: `bulkReprocessCases`, `bulkUpdateCasePriority` and `bulkUpdateCaseStatus`. Managing case queues is one of the purposes that the plugin's Claude marketplace listing gives for connecting a Duvo workspace.